**Our leadership sees AI coding agents as a modest efficiency boost. What does Anthropic's 2026 Agentic Coding Trends Report predict for companies that think that way?**

Anthropic's 2026 Agentic Coding Trends Report forecasts that organizations treating agentic coding as an incremental productivity tool will discover they are "competing in a game with new rules." It contrasts them with organizations that treat agentic coding as a strategic priority in 2026, which it predicts will define what becomes possible. Both statements are Anthropic's forecasts about 2026, and the dividing line the report draws is how an organization regards agentic coding: as a strategic priority or as an incremental tool.